A cloud engineer runs his team's Claude Agent SDK agent through Amazon Bedrock. Sessions come in bursts about half an hour apart, beyond Bedrock's default 5-minute cache lifetime for his turns, and he wants entries to survive the gap.

He passes two environment variables in the options given to `query()`. In Python:

```python
from claude_agent_sdk import ClaudeAgentOptions, query
import asyncio


async def main():
    options = ClaudeAgentOptions(
        env={
            "CLAUDE_CODE_USE_BEDROCK": "1",
            "ENABLE_PROMPT_CACHING_1H": "1",
        },
    )
    async for message in query(prompt="Summarize this project", options=options):
        print(message)


asyncio.run(main())
```

The TypeScript options object is:

```typescript
const options = {
  env: {
    ...process.env,
    CLAUDE_CODE_USE_BEDROCK: "1",
    ENABLE_PROMPT_CACHING_1H: "1",
  },
};
```

`ENABLE_PROMPT_CACHING_1H` requests the 1-hour lifetime, whose writes are billed at a higher rate than 5-minute writes. `CLAUDE_CODE_USE_BEDROCK` needs working AWS credentials for Amazon Bedrock; the query fails without them.